Lena looks after operations at a nonprofit and keeps an inventory of what each installed plugin can call. She has already recorded the reporting tools of one marketing plugin and now needs the remainder: anything about destinations, the account, billing or reaching the vendor.

For the Windsor.ai plugin in the Claude marketplace, the published list of tools (the named operations available to Claude) includes four with "destination" in the name:

```
get_destinations
get_destination_setup_info
get_destination_tasks
create_destination_task
```

Four more are named for the current user, the login link, the subscription link and contacting Windsor:

```
get_current_user
get_windsor_login_url
get_subscription_url
contact_windsor
```

Six of these eight start with `get_`, and the exceptions are `create_destination_task` and `contact_windsor`. Lena can enter all eight alongside the plugin's other tools, such as `get_data` and `execute_action`.